A computer science student copied two snippets for embedding video meetings into his class project. One passes callbacks, the other awaits promises, and the object names don't match. He can't tell why the same product looks so different.

The snippets come from the two integration styles of the Zoom Meeting SDK for Web. The Zoom plugin in Anthropic's knowledge-work-plugins repository flags this confusion in its reference "Forum-Derived Top Questions (Meeting SDK)". Client View is loaded from the CDN and uses the `ZoomMtg.*` callback style. Component View is installed through npm and has promise-based APIs, using this call:

```js
ZoomMtgEmbedded.createClient()
```

So a snippet with `ZoomMtg.*` and callbacks belongs to Client View, and one with `ZoomMtgEmbedded` and promises belongs to Component View.